An AI agent for work that has its own virtual computer, and takes on workflows from deep research to coding, is listed in the Business intelligence category of "Powered by Claude": it is SuperNinja, made by NinjaTech AI. Documentation sites meant for human readers as well as LLMs are the product of another business in that Anthropic directory of companies using Claude. That AI-native documentation platform is Mintlify, which falls under Creative content in addition to Business intelligence.